**Design note: writing our own worker for self-hosted Managed Agents**

*Context.* Self-hosted sandboxes in Claude Managed Agents (beta) come with prebuilt workers in the `ant` CLI and in the Python, TypeScript and Go SDKs. A team writes its own in two situations. One is wanting finer control than the prebuilt workers offer. The other is using Claude Models on Google Cloud (Anthropic managed), where a self-implemented worker takes the place of the CLI or SDK worker.

*Approach.* The custom worker calls the Environments Work endpoints directly and takes over everything that the SDK workers would have done.

*Responsibilities for each work item.* A work item is the unit that the worker claims from the queue. The duties include the following, though the list is not exhaustive:

- Acknowledge the item.
- Send heartbeats.
- Download the agent's skills.
- Execute only those tool calls that the session's permission policy allows.
- Send each result back as an event of type `user.tool_result` or `user.custom_tool_result`.
- Stop the item once the work is over.

*Reference implementations.* Because the list above is partial, implementers should read the worker code that ships in the SDK repositories:

| SDK | Repository | Directory |
| --- | --- | --- |
| Python | `anthropics/anthropic-sdk-python` | `src/anthropic/lib/environments` |
| TypeScript | `anthropics/anthropic-sdk-typescript` | `src/lib/environments` |
| Go | `anthropics/anthropic-sdk-go` | `lib/environments` |

*Review criterion.* The implementation is ready when its handling of a work item matches an SDK worker's, from acknowledgment through the final stop, and when no tool call outside the permission policy gets executed.